**Q: We're about to load a pile of new jobs and candidates into Greenhouse. I figured Claude's connector has to create them one at a time. Is that how it works?**

No. The official Greenhouse MCP server, the connector between Claude and a Greenhouse recruiting workspace, includes bulk creation tools, and jobs and candidates are both covered. Its Claude marketplace listing names six of them:

- `bulk_create_candidates`
- `bulk_create_jobs`
- `bulk_create_openings`
- `bulk_create_users`
- `bulk_create_custom_field_options`
- `bulk_create_blocked_spam_sources`

For your case, the relevant two are `bulk_create_jobs` and `bulk_create_candidates`. The other four create openings, users, custom field options and blocked spam sources in bulk.